A newsletter studio wants editors to watch a copywriting helper type its draft word by word. The developer turned on live text for the main session feed, yet the helper's panel stays blank while it writes.

Previews in Claude Managed Agents (beta) belong to the connection's own thread. The `event_deltas[]` parameter lets a stream preview text as the model generates it, and a connection previews only the thread it is reading. A child thread's previews never show up on the session-level stream, `/v1/sessions/{session_id}/events/stream`.

The copywriter is a subagent with its own session thread, so the studio opens that thread's stream:

```
/v1/sessions/{session_id}/threads/{thread_id}/stream
```

This endpoint takes the same `event_deltas[]` parameter as the session-level one. If editors want to watch a copywriter and a headline writer side by side, the app needs one thread stream connection for each of them.